**`effort` and `inference_geo`: the two 400 cases**

`effort` and `inference_geo`, both keys of the `model` object in Claude Managed Agents, can each produce a 400 error when the chosen model cannot honor them. For `effort`, the error comes when a per-session `model` override, supplied at session creation, names a level that the model doesn't support. For `inference_geo`, the pin on the geography serving model requests, the error comes when the model doesn't support geographic inference pinning.